**Up to 85% fewer tokens for agents with many tools**

Token usage can drop by up to 85%, with better tool selection accuracy, when tools are discovered on demand and not all defined upfront, according to Anthropic. This matters once an agent has 15-20+ tools, the point at which the model spends significant context and attention just understanding its options. Anthropic's January 23, 2026 article "Building multi-agent systems: When and how to use them" suggests looking at this option before moving to multiple agents. The feature that gives Claude this on-demand discovery is the Tool Search Tool.